`data/tls.key`, `data/ca.crt`, `data/ca.key` and `data/tls.ext` are all reused when you manually renew the server certificate of a Claude Platform MCP tunnel (research preview) on Docker Compose. The renewal replaces `data/tls.crt`, and the CA registered in the Claude Console doesn't change. In a fresh shell, export `TUNNEL_DOMAIN` first, then run from `mcp-tunnel/`:

```bash
export TUNNEL_DOMAIN=YOUR_TUNNEL_DOMAIN_HERE
openssl req -new -key data/tls.key -out /tmp/server.csr \
  -subj "/CN=${TUNNEL_DOMAIN}"
openssl x509 -req -in /tmp/server.csr \
  -CA data/ca.crt -CAkey data/ca.key -CAcreateserial \
  -out data/tls.crt -days 90 \
  -extfile data/tls.ext
```